**Q: We're about to add single sign-on and a secret manager to our self-hosted Claude Managed Agents deployment. Will the server start making new outbound connections?**

Yes. Once you configure single sign-on, the server connects to the identity providers that you list. Once you configure a secret manager or a key management service, it connects to that service, and also to the services that issue the server's credential for it, so allow for both in your network rules.

Two more destinations work the same opt-in way: an OpenTelemetry collector, if you configure one, and any other service that you configure the server to call. None of these connections happen unless you set them up.